**Telemetry content capture** is a Claude for Government setting that selects which content each product adds to the telemetry it sends to the agency's collector. It offers five categories: **Prompts**, **Claude's responses**, **Tool inputs**, **Tool results**, and **Full requests and responses**. By default no content is captured. Anything that is captured goes only to the agency's own collector and is never sent to Anthropic. The setting applies to all products.